Between 0.95 and 1 was the window Anthropic opened on May 22, 2025 for adjusting nucleus sampling on Messages API requests that had extended thinking turned on. A value such as 0.9 lay outside that window. The Claude API parameter that accepted those values while extended thinking was enabled was `top_p`.